**Check the stop reason before reading Claude Sonnet 5.6 output**

Code that goes straight to the response content needs one extra step after a migration to Claude Sonnet 5.6. The model's safety classifiers can turn down a prompt that an earlier model answered, so look for `stop_reason: "refusal"` ahead of the content. To learn why the request was declined, inspect the field that can carry a refusal category: `stop_details` in the Messages API response, `stopDetails` in the Java and PHP SDKs, or `StopDetails` in the C# and Go SDKs. That category also selects the retry model, provided you have opted in to default fallback.